**Q: I'm mapping the entity-compliance CSV from claude-for-legal into another spreadsheet. It's one row per entity, right?**

A: No. The CSV export (`--export`) of the entity-compliance skill in Anthropic's corporate-legal plugin has one row per filing per jurisdiction. An entity gets multiple rows, one for each jurisdiction × filing type combination. For example, an entity with two filing types in each of two jurisdictions would take four rows.

The export has these 14 columns:

```
Entity Name, Entity Type, State of Formation, Formation Date, Status,
Registered Agent, Jurisdiction, Qualification Type, Filing Type, Due Date,
Last Filed, Last Fee, Good Standing Confirmed, Notes
```

A mapping should therefore expect the same Entity Name on several rows, told apart by Jurisdiction and Filing Type.